Henrik manages Windows laptops for an engineering department. He pushed a Claude Code policy file with a typo in it. The next morning a developer who works in WSL reports that the settings she keeps in `/etc/claude-code` no longer apply, and a colleague says the same about values in his own user registry hive.

This is the behavior that Claude Code 2.1.282 introduced on September 24, 2026, for Windows and WSL managed settings. An admin policy can sit in HKLM, the machine-wide registry hive, or in `managed-settings.json`. When such a policy is present but invalid or unreadable, it keeps the user-writable locations from applying: HKCU, the per-user hive, and `/etc/claude-code` in WSL. A broken policy therefore does not hand control to settings that users can edit. Henrik's task is to correct the faulty policy.